`insertContentToMailActiveEditor` is the Zoom Apps SDK method a mail plugin calls to place HTML content into the active Zoom Mail composer. The Zoom Mail reference (`zmail-sdk.md`) in the partner-built Zoom plugin for Claude says the HTML passed to the editor must comply with Tiptap specifications. Its example, where `sdk` is `window.zoomSdk`, inserts a single paragraph:

```javascript
await sdk.insertContentToMailActiveEditor({
  html: '<p>This content will be inserted into the email body.</p>'
});
```